**Q: Where do I configure how long idle workspaces are kept on Docker Compose? Self-hosted Claude Managed Agents, coming from 0.16.0.**

In `.env`, with `CMA_SANDBOX_WORKSPACE_KEEP`. After an upgrade from 0.16.0 or earlier, each session's `/workspace` directory usually stays on disk for 7 idle days. To shorten that period, give the variable a value such as `3d`:

```
CMA_SANDBOX_WORKSPACE_KEEP=3d
```

If you're happy with the 7-day period, you don't need the variable, but you do need to leave disk space on the Compose host for every session's `/workspace` during that time. With a shorter value, still plan room for the workspaces that remain within the period you choose.